**Example: a user's text that the EFS reviewer never sees**

Imagine a platform on Amazon Bedrock whose application inserts text written by Example Co's users into the instructions it gives Claude. Example Co uses Enterprise Frontier Safeguards (EFS) and holds the bucket and key itself, so its own staff review the transcripts. Those reviewers would find the users' text missing. The reason is that customer-held transcripts leave out the platform's tool definitions and its system prompt, which makes the system prompt the place where the platform should not put users' content.